**Q: I added one tool halfway through a chat on Claude Sonnet 5.6, and the next call failed with something about a "different conversation." It's the same conversation! What's going on?**

The request failed the prefix check. When you send a thinking block back to Claude Sonnet 5.6, the Messages API verifies that nothing before that block has changed: the system prompt, the tools, and every earlier message. Editing the tool list altered that prefix, and by default a request that fails the check returns a "bound to a different conversation" 400 error.

The lasting fix is an append-only conversation, where earlier content is never edited. If an edit is unavoidable, send the `thinking-binding-controls-2026-08-01` beta header and set `prefix_mismatch_behavior` to `"drop_block"` under `thinking.block_binding`. Treat that as a stopgap, because dropping blocks can raise output tokens.